`unrestricted` networking in Claude Managed Agents gives the entire sandbox full egress. The opening is not confined to the web tools `web_search` and `web_fetch`. This mode is the alternative to `limited` networking for a job whose sites can't be listed in `allowed_hosts` ahead of time. Secrets and sensitive files should stay out of the sandbox when it is in use. Anyone setting up the environment for another person should offer the mode with that warning and leave the decision to them.